On Sunday evening a fourth-grade teacher lists what she still owes for the week: a quiz, an outline for the next unit, a plan for a child who struggles with behavior, and comments for report cards. She would like one place to get drafts of all of them without learning complicated software.

Each item on her list is something MagicSchool's platform can produce. MagicSchool is an AI copilot for educators and students that uses Claude. With simple prompting from teachers, it can generate over a dozen artifacts, meaning materials a teacher needs for work. According to Anthropic's case study, these range from curriculum plans and quizzes to behavior support plans and report card comments. The teacher's part is to write a simple prompt describing the item she needs.